**Q: My instinct is that an offer should show the whole package rather than lead with salary alone. Does the `/draft-offer` skill in Anthropic's HR plugin agree?**

It does. The first of the skill's three tips reads: "**Include total comp** — Candidates compare total compensation, not just base." The reasoning is about how candidates weigh an offer: according to the skill, they look at the full package, so base salary alone is not the figure they compare. The output template reflects this advice. Its Compensation Package table lists base salary, equity, signing bonus and target bonus (the two bonuses if applicable), then ends with a Total First-Year Comp row. The skill is in the `human-resources` plugin of Anthropic's `anthropics/knowledge-work-plugins` repository.